A commercial customer who needs to know which services are contractually eligible under Anthropic's Business Associate Agreement (BAA), for instance a Claude Enterprise organization checking Claude Code or Cowork, should go to the Anthropic Trust Center. The contractual list of Eligible Services is kept there, in a document titled the Implementation Guide for HIPAA Entities.